`ANTHROPIC_AWS_WORKSPACE_ID` holds the ID of a Claude Platform on AWS workspace, and `AWS_REGION` holds the single AWS region to which that workspace is bound. Once both environment variables are set, the platform's SDK clients read them automatically. The values below are examples, so replace them with your own workspace ID and its region.

```bash
export ANTHROPIC_AWS_WORKSPACE_ID='wrkspc_01AbCdEf23GhIj'
export AWS_REGION='us-west-2'
```